# Worked Example: Reviewing One HubSpot Deal with `crm-autopilot`

Suppose the owner of a small business has installed Anthropic's small-business plugin and asks, about one particular deal, "is this deal up to date." That phrase is one of the triggers for the cleanup checklist of the plugin's `crm-autopilot` skill, which lives in the anthropics/knowledge-work-plugins GitHub repository. The other triggers are "clean up HubSpot" and "clean up Salesforce," also scoped to a specific deal.

In this hypothetical case, a deal contact sent an email five days ago thanking the owner for the pricing. The deal's `notes_last_updated` field is three weeks old, and `hs_next_step` still says "send pricing." Two of the checklist's items apply.

1. **Last activity is stale.** The evidence is the email's subject and date. It qualifies because the check looks for an email thread or calendar event with a deal contact in the last 14 days that is newer than `notes_last_updated`. The proposed action is to log the missing activity. The skill tells Claude not to mark the deal itself, since logging the activity updates `notes_last_updated` automatically.
2. **The next step is out of date.** The same email shows that pricing was sent. The proposed action is a new value, or a blank field if the step is completed, shown side by side as current → proposed. A blank `hs_next_step` would also have been flagged if a recent meeting had explicitly set a next action.

This layout follows the required format: a numbered list giving what was flagged, the evidence (email subject and date, or meeting title and date) and the proposed action, with "flag only" used for stage changes. Claude's instructions end with a request for approval, one item at a time or all together.